`handle_tool()` is where custom tools run in the "Ship Your First Managed Agent" workshop on Claude Managed Agents, and it executes on the local machine. According to the workshop's AGENTS.md, a custom tool call made by a sub-agent arrives on the session stream with `session_thread_id` set. Such a call needs no special treatment: it is answered like any other custom tool call.